**Fast mode for Opus 5.6 on Google Cloud**

Fast mode for Opus 5.6 arrived in Claude Code 2.1.354 on two platforms: Google Cloud's Agent Platform (Vertex) and Claude Models on Google Cloud (Anthropic managed). The release also changed what happens where Opus 5.6 can't run fast. In that case, a new session in the terminal or VS Code that has fast mode on stays on Opus 5.5. Picking Opus 5.6 in the model menu makes the switch.